The README of the GitHub repository anthropics/claude-desktop-buddy explains why Anthropic offers a BLE (Bluetooth Low Energy) API for maker devices. In it Anthropic writes, "We've been impressed by the creativity of the maker community around Claude," and describes a lightweight, opt-in API as its way of making it easier to build fun little hardware devices that integrate with Claude.